**Q: We're the ones being accused, not the rights holder. My understanding is the ip-legal triage weighs the same factors either way but points us somewhere different. Right?**

That matches how the `infringement-triage` skill in Anthropic's claude-for-legal repository describes it: "The factors are symmetric but the output differs." This is why its intake asks about posture first, meaning whether you are the potentially senior party (someone is taking yours) or the potentially accused party (you are the one being looked at). A "mine's being copied" triage routes toward an assertion letter. A "we might be exposed" triage, which is your situation, routes toward a risk memo. Either way the result is a triage for attorney review and not a finding of infringement or non-infringement.